**Rebooting, syncing and reprovisioning Zoom Phone devices**

Rebooting a desk phone and syncing deskphones both count as write actions in Zoom Phone's granular OAuth scopes, while changing a device's provision template counts as an update action. That classification comes from the scope tables in the OAuth skill of the Zoom plugin, in the anthropics/knowledge-work-plugins repository. A reboot uses `phone:write:reboot_device`, a sync uses `phone:write:sync_device`, and a template change uses `phone:update:device_provision_template`, with `:admin` or `:master` appended.

```
phone:write:reboot_device:master
phone:write:sync_device:master
phone:update:device_provision_template:master
```